**Failure paths in `connectSignalingSocket` (Zoom plugin RTMS bot example)**

`connectSignalingSocket` makes one attempt at the signaling WebSocket in the RTMS (Real-Time Media Streams) bot example of the Zoom plugin in anthropics/knowledge-work-plugins. It starts a timer of `config.connection_timeout_ms`. If no handshake response arrives in that time, it closes the socket and rejects with "Signaling connection timeout". The socket's `error` and `close` events also clear the timer and reject, and the `close` rejection includes the close code and reason.

```javascript
const timeoutId = setTimeout(() => {
    ws.close();
    reject(new Error('Signaling connection timeout'));
}, config.connection_timeout_ms);
```